Fatima runs engineering for a fitness-scheduling product whose login screens are hosted by an outside identity vendor. She'd like users who add her connector in Claude to create an account with their Claude login, but she suspects that outsourcing rules her out.

Vendor hosting alone doesn't disqualify her. Signing in with Claude, a beta option for remote connectors with a Verified listing, requires control of the authorization server. Control means that she can change three things, even if a vendor hosts them: the authorization endpoint, the login page and the permission screen, where a person allows Claude to access their account. Fatima should confirm with the vendor that all three are editable. To build and publish, she also needs items such as a test server and a domain of her own.